The scheduling assistant of a veterinary clinic chain began as a Python script that held Claude to one action per response. Now the booking website is being rebuilt in PHP and a desktop front-desk app in C#, and autocomplete in neither editor recognizes the name copied from the script.

The setting is the flag that turns off parallel tool use, meaning several tool calls in a single response. It lives inside the `tool_choice` object, and the Claude SDKs spell it differently:

| SDK language | Spelling |
| --- | --- |
| Python | `disable_parallel_tool_use` |
| Java, PHP | `disableParallelToolUse` |
| C#, Go | `DisableParallelToolUse` |

The website therefore sets `disableParallelToolUse` to `true`, and the desktop app sets `DisableParallelToolUse` to `true`. With the `tool_choice` type `auto`, Claude calls at most one tool; with `any` or `tool`, exactly one. Models without forced tool use return a 400 error for `any` and `tool`.